**Q: I thought plugin review for Anthropic's directory was a simple pass or fail. Mine is apparently waiting on a person. Is that a rejection?**

It isn't. A finished scan by Anthropic's directory leaves a plugin version in one of three states:

- **Passes every check:** the version can be published. Passing alone doesn't make it live; it still has to be published.
- **Held for a reviewer:** an Anthropic reviewer reads the version, and it can go live only after that reviewer clears it.
- **Doesn't pass:** the developer portal at claude.ai/directory/manage lists the rules that the version breaks.

Yours is in the second state, so the next step belongs to the reviewer. The plugin pre-submission checklist lists the findings that cause a version to be held.